**Q: Claude Cowork is desktop only, right? I'm away from my main machine a lot, so I had ruled it out.**

No, it isn't limited to desktop. Claude Cowork, Anthropic's product for collaborating with Claude on shared workspaces and long-running tasks, can be used on three platforms: web, desktop, and mobile. Desktop is only one of the options, so being away from your main machine is not a reason to rule Cowork out. When the desktop version isn't within reach, you still have the web and mobile versions to turn to.